**Q: So I was looking for top-level `name` and `version` fields in an MCP discovery result and couldn't find any. Where does the server say who it is? A full example would help.**

Look inside `_meta`, under the key `io.modelcontextprotocol/serverInfo`. The Model Context Protocol (MCP) 2026-07-28 specification gives this sample `DiscoverResult`, the payload a server returns for `server/discover`:

```json
{
  "resultType": "complete",
  "supportedVersions": ["2026-07-28"],
  "capabilities": {
    "tools": {},
    "resources": {}
  },
  "_meta": {
    "io.modelcontextprotocol/serverInfo": {
      "name": "ExampleServer",
      "version": "1.0.0"
    }
  },
  "instructions": "This server provides weather and resource utilities. Prefer `get_weather` for forecast lookups.",
  "ttlMs": 3600000,
  "cacheScope": "public"
}
```

This server calls itself `ExampleServer` version `1.0.0`, offers tools and resources, and allows public caching for 3600000 milliseconds. Since `_meta` is optional in `DiscoverResult`, handle results that omit it.